`end_turn` is the `stop_reason` at which structured JSON output from the Claude API is ready to read, so check the field before parsing anything. On Claude Opus 5.6 and Claude Sonnet 5.6, even a 200 can hold cut-short JSON. At `end_turn`, the JSON is in the last `text` block of `content`. Look values up by key, because their order can vary.

```python
if response.stop_reason == "end_turn":
    text_blocks = [b for b in response.content if b.type == "text"]
    json_block = text_blocks[-1]  # the last text block holds the JSON
```